A developer at a public library has written code that checks whether a book is on the shelf, and he wants Claude to be able to ask for that check while helping patrons. He wonders how Claude would know the check exists.

With the Claude Messages API, he writes a tool definition: a block of JSON that tells Claude a tool exists. He sends it in the `tools` list of each request. A definition has four parts: `name`, `description`, `input_schema`, and `input_examples`, which is optional.

```json
{
  "name": "check_book_availability",
  "description": "Returns whether a single book is on the shelf …",
  "input_schema": {
    "type": "object",
    "properties": {
      "title": {
        "type": "string",
        "description": "Full title of the book."
      }
    },
    "required": ["title"]
  },
  "input_examples": [
    {"title": "Middlemarch"}
  ]
}
```

The description above is cut short; a real one should run at least three to four sentences.